MCP connector tool lists are not always stable between requests, and preserved thinking judges that instability per model. In preserved thinking, a replayed `thinking` block passes the prefix check only if the conversation before it is unchanged. For blocks from Claude Fable 5.2, a connector tool list that differs from one request to the next counts as an edit to that conversation. For blocks from Claude Fable 5.1 or Claude Opus 5.5, the same difference is not an edit.